Testing swipes or long presses in a tvOS app calls for a physical Apple TV, but moving, selecting, going back, and typing can all be done on an Apple TV simulator inside Claude Code Desktop. With the keyboard, first click the TV screen, then navigate using the arrow keys, press **Return** to select and **Esc** to go back, and type after selecting a text field. With the mouse, click buttons on the remote beside the screen. Both methods are part of the iOS Simulator pane, a macOS public beta that supports Apple TV on Claude Desktop v18.35363.0 or later.